**Windsor.ai for Paid Media on LinkedIn: what can it change?**

In LinkedIn Ads, the plugin can pause or enable campaigns and ads, and it can set budgets, schedules and targeting. It can also create ads from existing posts, which is the one creation action that its Claude marketplace listing names for LinkedIn Ads. Creating campaigns appears in the listing for Google Ads and Meta Ads but is not among the LinkedIn changes. As on the other platforms, the listing says Claude asks you to confirm each change, and new ads start paused or as drafts.